Repeated refunds on a single product can reveal a theme before any customer writes a review about it. That is the reason the review-reputation skill in Anthropic's Small Business plugin pulls Stripe refunds with `GET /v1/refunds`, covering the same date window as its dispute query. The dispute query itself is `GET /v1/disputes`, made via `stripe_api_read`, limited to disputes created in that window and read with their `reason` and `status` fields.